Real-time compiler diagnostics, code navigation and language-aware analysis become available to Claude Code on Elixir projects once a particular plugin is enabled. The engine behind these features is ElixirLS, a language server for Elixir. The plugin that connects it to Claude Code is called Elixir LS and appears in the Claude marketplace as `elixir-ls-lsp`.